**Q: Which Zoom classic scopes handle whiteboard import files, uploading versus downloading?**

The `whiteboard_file` scopes do, and they split by direction. The partner-built Zoom plugin for Claude, in the anthropics/knowledge-work-plugins repository, lists four of them in its classic OAuth scopes reference.

Downloading belongs to the read pair: `whiteboard_file:read` and `whiteboard_file:read:admin` are each associated with the Download Imported Whiteboard File API, and both are described as "View whiteboard file information".

Uploading belongs to the write pair: `whiteboard_file:write` and `whiteboard_file:write:admin` are each associated with the Upload file for whiteboard import API. Each of the four scopes has exactly one API listed, so the download API does not appear under the write scopes.